**Invoice-billed and interested in sharing Claude Code sessions**

An organization that pays Anthropic by invoice and wants to contribute its Claude Code sessions to improving Claude will find no join option in its settings. The right contact is the organization's Anthropic account executive, who is the person to ask about eligibility. The program to ask about is the Development Partner Program, which accounts on prepaid billing join through Claude Console instead.